**When a role, group, or organization ID stops resolving in the Compliance API**

Deleting a role or group, or unlinking an organization from the parent tree, puts that record out of reach of a Claude Compliance API key. Later requests that use its `role_id`, `group_id`, or `org_uuid` get a 404 `not_found_error`, the same result as for an ID that never existed. Only the organization variant repeats the ID:

```text
The "ce86b5f3-7c16-48b3-a9f3-e1d2c4b8a0f1" organization does not exist or the requester is not authorized to access it.
```

For the other two, the text is simply `Role not found.` or `Group not found.`